Sharing scheduling links is one of the tasks that a Claude marketplace plugin says it supports. The tool named for a single-use link is `scheduling_links-create_single_use_scheduling_link`, and the sharing tool is `shares-create_share`. A separate tool, `locations-list_user_meeting_locations`, is named for listing a user's meeting locations. These three names appear in the tool list of the Calendly plugin for Claude.